Yuki, a front-end engineer, wants a warning only when two things are true at once: the file is TypeScript, and the edit adds a console log. One regex line cannot check both the path and the new text.

The hookify plugin's advanced format handles this. As the writing-hookify-rules skill in Anthropic's claude-plugins-official repository explains, a complex rule uses a `conditions` list instead of a single `pattern`. Each condition has three parts: a `field` to check, an `operator` saying how to match, and a `pattern` holding the regex or string. All conditions must match for the rule to trigger.

```yaml
event: file
conditions:
  - field: file_path
    operator: regex_match
    pattern: \.tsx?$
  - field: new_text
    operator: regex_match
    pattern: console\.log\(
```

If Yuki's edit meets only one of these two conditions, the rule stays quiet.